**Starting fresh from a summary**

An assistant on a preserved-thinking model such as Claude Fable 5.2 summarizes its history but resends the last few turns, and their thinking fails the check because the history before them changed. One replacement stops resending them: the request holds only the summary and the new turn, which is called simple compaction. The same swap works for a background-summary scheme. Products able to use the Claude API's server-side compaction or context editing can choose those instead.